# How to find out why a customer has no EFS status

On Claude Platform, a platform that offers Enterprise Frontier Safeguards (EFS) reads each customer's EFS status from the customer's user profile, in `programs.efs` (`Programs.Efs` in C# and Go). The value is empty when your organization isn't set up for programs, or when the customer isn't marked as eligible. Empty means `null`, which appears as `None` in Python and Rust, `nil` in Ruby, and `Optional.empty()` in Java.

An empty value tells you nothing about whether Anthropic declined the user profile. For a profile that carries a mark, a decline normally reads `rejected`.

These steps are for a customer your platform would mark. For a customer who applies to Anthropic directly, only step 1 applies.

1. **Read the status again.** Retrieve that one user profile, and send no beta whose name starts with `user-profiles-`. Some of those betas leave `programs` out of the response.
2. **Look for the mark.** Retrieve the profile once more, this time with the `platform-efs-attestation-2026-11-05` beta, and read `policy_attestations`. Java and PHP call the field `policyAttestations`, while C# and Go call it `PolicyAttestations`. The field might be empty without that beta, so such a response can't confirm a mark. If the mark was made in the Claude Console, its type might be `unspecified`, and it counts all the same.
3. **Mark the customer if needed.** When there is no mark and you found the customer eligible, follow the procedure to create and mark the user profile. A user profile that stands for your whole application must not be marked.
4. **Escalate.** If the customer is marked and `programs.efs` is still `null`, ask your Anthropic account team.